**The computer use overhead numbers all say "about." How do I get a real figure for my own request?**

Read `usage` in the response, which reports the exact token count for that request. To get a number before sending anything, use the token counting endpoint, which estimates it in advance.

Approximate figures for Claude's computer use tool vary with the setup, so measuring is worthwhile. With default members, `computer_toolset_20260801` adds about 4,590 input tokens on Claude Sonnet 5 and about 4,520 on the other supported models, and disabling `zoom` with `configs` removes about 410. A practical routine is to estimate with the token counting endpoint while planning, then confirm against `usage` after a real call.